A portfolio manager who forwards company snapshots to colleagues wants every page to show where the data came from, that the analysis was AI-generated, and when.

The S&P Global plugin's tear-sheet skill, in the anthropics/financial-services repository, covers this with `createFooter(date)`. The function returns a docx `Footer` holding two centered italic lines at size 14 (7pt) in color 666666. A call such as this one:

```javascript
createFooter("February 23, 2026")
```

produces:

```
Data: S&P Capital IQ via Kensho | Analysis: AI-generated | February 23, 2026
For informational purposes only. Not investment advice.
```

Only the date string is passed in; the rest of the wording is fixed. The skill tells Claude to pass the result to the Document constructor's `footers.default` property, and it requires this footer on every tear sheet, for every audience type, on every page.